Jun already transcribes single files with Zoom and is moving a documentary studio's footage to bulk processing. He wonders whether he can copy his existing settings across unchanged.

For a batch job in the Zoom AI Services Scribe API, the settings go in the required `config` object of `POST /aiservices/scribe/jobs`. The Scribe API reference in the Zoom plugin for Claude lists seven subfields:

```
language
word_time_offsets
channel_separation
diarization
profanity_filter
output_format
segmentation_mode
```

Six of these also appear among the common `config` fields of the synchronous endpoint, `POST /aiservices/scribe/transcribe`. The lists differ in two places. The batch list includes `segmentation_mode`, which the synchronous list does not show, and the synchronous list includes `timestamps`, which the batch list does not show. Jun reviews those two fields before reusing his settings.